**Choosing a proxy by what it has to do**

A Claude Code or Agent SDK deployment can use a custom-built proxy or an existing one, and the job points to the tool. Inspecting and modifying HTTPS traffic calls for TLS termination, which mitmproxy provides. Adding auth headers in a production-grade proxy fits Envoy Proxy and its `credential_injector` filter. For caching together with access control lists, there is Squid. Credential injection plus rate limiting in an LLM gateway is what LiteLLM offers.